An internal helpdesk bot at a logistics company has a tool that launches many agents in parallel. Its maintainer worries about token bills, since one request can spawn many subagent conversations, and he wants the tool left alone unless someone asked for it.

Anthropic's orchestration mode example for the Claude API writes that restriction into the description of its custom `Workflow` tool, which fans subtasks out to parallel agents. The opt-in rule, as a Python string fragment:

```python
"Opt-in: only use this tool when the user explicitly asks for a workflow, or when a "
"system message confirms that orchestration mode is on.\n\n"
```

Two triggers count. One is an explicit request from the user. The other is a system message confirming orchestration mode, a session-level switch that the application builds itself. The example sends that confirmation as a mid-conversation system message, available only on models and platforms that support the feature.